Each morning a ski resort publishes a slope report, and its developer wants Claude to draft it with the same instructions and tools all winter. He is unsure what should be set up in November and what should happen at dawn each day.

Claude Managed Agents (beta) answers with two objects used at different frequencies:

| Object | Call | How often |
|---|---|---|
| Agent | `POST /v1/agents` | Once |
| Session | `POST /v1/sessions` | Every run |

The Agent is a persisted config holding the model, system prompt, tools, MCP servers and skills. A Session is one run, and it always references an agent that already exists, so the order cannot be reversed.

In November he creates the agent and stores `agent.id` and `agent.version`. At dawn his job starts a session that points to it, for example with `agent: "agent_abc123"`, which selects the latest version.